**Q: I came across a mention of a "weekly-report" skill for something called StockPilot. Where does it live, and what is it part of?**

It is the file `agent-decomposition/.claude/skills/weekly-report/SKILL.md` in Anthropic's GitHub repository anthropics/cwc-workshops. StockPilot is the exercise for Workshop W5 at Code with Claude 2026. Participants inherit an inventory-management agent for an outdoor-gear retailer and decompose it using Skills, code execution and one subagent. The inventory data behind the agent is simulated, and the weekly-report skill defines the agent's weekly inventory report. Before you build on it, note the label the materials carry: "Workshop materials. Not maintained and not accepting contributions."